Mei allocates Claude usage to departments, and an analyst moved from the marketing group to the research group mid-month. Her hand-kept roster puts the whole month under research.

The `rbac_group_ids[]` filter of the Claude API's Get Per-User Token Usage endpoint follows membership day by day. A row matches when the user belonged to any listed RBAC group on the UTC day the usage occurred, so filtering on marketing catches the days before the move. The filter accepts tagged group IDs (`rbac_group_...`) or bare group UUIDs, up to 100.

```http
GET /v1/organizations/analytics/user_usage_report?starting_at=2026-05-01T00:00:00Z&rbac_group_ids[]=rbac_group_...
```

Usage with no group attribution never matches, and the filter cannot be combined with `group_by[]=claude_tag_user_id`. This legacy endpoint is available to organizations on a Claude Enterprise plan and requires an API key with the `read:analytics` scope.